Starting from an empty `login.py`, the developer of a piano-tuner scheduling tool expects to import a ready-made client for Claude account login.

No SDK covers `auth.claude.com`, the host for Sign in with Claude (beta, subject to change), so Python code sends its own HTTP requests there, using `httpx` and `authlib`. The file starts with the shared setup:

```python
import os
from pathlib import Path

import httpx
from authlib.oauth2.rfc7636 import create_s256_code_challenge

AUTH = "https://auth.claude.com"
CLIENT_ID = "clid_01ABcDeFgHiJkLmNoPqRsTuV"
REDIRECT_URI = "https://app.example.com/claude/callback"

def client_assertion() -> str:
    return Path(os.environ["CLIENT_ASSERTION_FILE"]).read_text().strip()
```

The client ID shown is a sample; he copies his own from platform.claude.com after registering his OAuth app. The function returns the client assertion, a short-lived JWT from his identity provider that authenticates the app. A public client has no assertion and omits that function.